The transport selection block ends the example server in the mcp-builder skill's guide to MCP (Model Context Protocol) TypeScript SDK v2, from Anthropic. In HTTP mode it mounts the handler at `/mcp` and listens on 127.0.0.1 at `PORT` or 3000; `createMcpExpressApp()` provides `express.json()` plus Host/Origin checks for localhost. Otherwise the server runs on stdio. `createServer` is the factory that builds the server.

```typescript
if (process.env.TRANSPORT === "http") {
  const handler = createMcpHandler(createServer);
  const app = createMcpExpressApp();
  const nodeHandler = toNodeHandler(handler);
  app.all("/mcp", (req, res) => void nodeHandler(req, res, req.body));

  const port = Number(process.env.PORT ?? 3000);
  app.listen(port, "127.0.0.1", () => {
    console.error(`example-mcp-server listening on http://127.0.0.1:${port}/mcp`);
  });
} else {
  serveStdio(createServer);
  console.error("example-mcp-server running on stdio");
}
```